A financial firm has two ways to connect Claude to providers such as Egnyte, Chronograph, Moody's, Morningstar, S&P Capital IQ or FactSet. It can install them one by one as MCP connectors, or reach them through one of Anthropic's finance plugins; in the plugin case, individual setup is still required. A pilot usually begins with just one or two of these market data, research or document providers, plus the Microsoft 365 connector for Outlook, Teams, SharePoint and OneDrive. This guidance comes from Anthropic's Claude adoption roadmap for financial firms.